Developers at a mapping startup report that their Claude Code cloud sessions die before doing any work. Tomás, who looks after the build infrastructure, only hears of it through chat complaints and wants an earlier signal.

The sessions run on runners, the processes that execute them on the company's hosts in a Claude Code self-hosted environment, which is in public beta on Team and Enterprise plans. The sample Prometheus alert `ClaudeRunnerInitErrorsHigh` signals sessions that fail before init, for example from the checkout hook, git, a token, or a pre-init crash. It sums init errors per namespace over 10 minutes and fires at warning severity when more than 3 persist for 5 minutes.

```yaml
- alert: ClaudeRunnerInitErrorsHigh
  expr: sum by (namespace) (increase(claude_code_self_hosted_runner_session_init_errors_total[10m])) > 3
  for: 5m
  labels: {severity: warning}
  annotations:
    summary: "Sessions are failing before init (checkout hook / git / token / pre-init crash)"
```

Tomás should tune the threshold for his fleet size.